A hobbyist cataloguing his birdwatching notes has vectors for every entry and one for his question. He has read that cosine similarity is the popular way to compare them, and wonders whether he must code that formula himself.

With Voyage AI embeddings a plain dot product does the job. The Claude Cookbooks embeddings guide explains that Voyage embeddings are normalized to length 1, so dot product and cosine similarity are the same. Its retrieval example scores and selects as follows:

```python
import numpy as np

similarities = np.dot(doc_embds, query_embd)

retrieved_id = np.argmax(similarities)
print(documents[retrieved_id])
```

`doc_embds` holds the document vectors, `query_embd` is the query vector, and `documents` is the list of original texts. `np.dot` produces one score per document, and `np.argmax` returns the position of the highest. For finding the K nearest vectors over a large corpus, the guide recommends the capabilities built into most vector databases.